Before Wei left the agency's platform team, he wrote a script that called Claude for Government's administrative API. His teammate Sam removed him from the admin list the day he departed, and was surprised to see the script still running successfully the next week.

Removal from the list doesn't touch keys. In Claude for Government, an admin API key that a tenant administrator created, or one that was given to them, continues to work after that person is removed as a tenant administrator. It stops only when someone revokes it. So when Sam clicks **Remove** on the Admins page of the tenant admin portal, he has ended Wei's portal access but not his keys. Sam has to revoke every admin API key that Wei created or received as a separate step.